**`archived_at` and the actor fields of a Claude API federation rule**

`archived_at` is a date-time or null on a Claude API `FederationRule` object. If it is set, the rule is archived and rejects token exchange. Three further fields record who acted on the rule: `created_by_actor_id`, `updated_by_actor_id` (the most recent update) and `archived_by_actor_id`. Each holds a tagged ID that starts with `user_` or `svac_`, or is null.